Consult triggers, not internal approval levels, fill the approval table when the user is a solo practitioner or a small firm with no hierarchy. For such a practice the sign-off question about cease-and-desist (C&D) letters is dropped or recast: the interviewer finds out when the lawyer brings in a colleague or outside counsel for a second opinion, and each approval is treated as "consult" instead of "route for approval." Claude receives this branching instruction from `cold-start-interview`, a skill in the ip-legal plugin of Anthropic's claude-for-legal repository.